**Q: How many different places can stop a Claude Managed Agents web tool from reaching a site? I keep fixing one setting and tripping over another.**

Three kinds of restriction can limit the hosts that `web_search` and `web_fetch` reach:

1. **The tool's own list.** This is `allowed_domains` or `blocked_domains` on that tool's `configs` entry in `agent_toolset_20260401`. Each tool has a separate list.
2. **The environment's `allowed_hosts`.** It counts only when the environment uses `limited` networking. `unrestricted` networking and self-hosted environments do not limit these tools.
3. **The organization's domain restrictions.** The organization's web search and web fetch settings, on the Console's Capabilities page, apply in sessions too.

Check all three for the host in question. A blocked `web_fetch` call returns an error result, while `web_search` leaves the excluded results out.